**Versioning an MCP server by date**

A publisher who wants to label Model Context Protocol (MCP) server releases by date should look closely at how the date is written. `2025.6.18` and `2025.06.18` differ by a single zero, yet the MCP Registry (preview) recommends the first and merely allows the second, and it flags both with a caution. Likewise, `2025.11.25` is recommended and `2025-06-18` is only allowed. The recommended forms are called semantic dates, and the other two are non-semantic dates.